A backpack seller uploads two photos, one from the front and one from the side, and asks Claude for a promotional video. He wonders whether the second photo matters or whether a sentence about the side pocket would do.

Both photos go in. The `quickdesign` skill, which directs Claude's use of the `quickdesign` media CLI, says to pass every relevant photo as a separate reference, and it calls describing the second angle in prose a regression. This works because both `nano-banana-2` (image edit) and Seedance 2.0 R2V (video) accept multiple `--reference-image` flags.

Inside the prompt, Claude points to the inputs with reference labels, short tags such as `@Image1`, `@Audio1` and `@Video1`. The seller's two pictures are each passed with their own `--reference-image` flag and named in the prompt as `@Image1` and `@Image2`.